**Telling Claude about a new setting that the application chose**

While Claude runs tools, the application itself may change something Claude needs to know, such as the working directory. Since this update is the operator's and not something the end user typed, it doesn't have to ride along as a text block beside the tool results. Don't repeat it after every tool result on Claude Sonnet 5.5, which can ignore instructions sent that way as a prompt injection. On Claude API models that accept one mid-conversation, the vehicle for such a value is a message with `role: "system"`.